Sealed Safety Data is data that an Enterprise Frontier Safeguards (EFS, beta) workspace stores in the bucket chosen under **Sealed Safety Data storage** in the Claude Console. On Claude Models on Google Cloud (Anthropic managed), it isn't guaranteed to reach that bucket right after EFS is turned on. Until the bucket selection takes effect, Sealed Safety Data might go to Anthropic-managed storage. An organization with a Legacy Zero Data Retention (ZDR) arrangement faces the same possibility.